If the program calling the Claude API is something you launch yourself on your own machine, such as a prototype you are iterating on, and it currently reads a legacy workspace key, you don't need to create another Developer API key to replace it. Claude Platform's answer for locally run code is CLI sign-in. A cURL request that relies on it obtains its token like this:

```
Authorization: Bearer $(ant auth print-credentials --access-token)
```